**What's left of an upload after Delete file succeeds?**

*I'm documenting our Claude Enterprise cleanup script for coworkers and want to state precisely what the Compliance API's Delete file misses.*

List two kinds of copies. One is a copy of the file in a chat's session in the cloud. The other applies to files uploaded to a chat with code execution on: the chat keeps its own copy for running code. Delete file removes neither.

Both are handled at the chat level. The code execution copy is deleted by deleting each chat that uses the file. Deleting a chat also deletes the cloud sessions that were started for it. There's a limit worth noting: sessions that those sessions started are not deleted with the chat.